**Worked example: checking the scan result of a Plugin's newest version**

An administrator at a Claude Enterprise organization wants to see who created the latest version of a Plugin called "Code Review Helper" and what its content scan reported. The Claude Plugins API serves this need; it is not offered to Claude Platform (Claude Console) organizations or to those with HIPAA readiness enabled.

The basic List Plugin Versions call is:

```bash
curl https://api.anthropic.com/v1/organizations/plugins/$PLUGIN_ID/versions \
    -H 'anthropic-version: 2026-10-21' \
    -H "Authorization: Bearer $ANTHROPIC_API_KEY"
```

By default this returns up to 20 versions. Only one is needed, because the version referenced by the Plugin's `latest_version_id` always sits first on the first page. The `limit` query parameter accepts 1 through 1000, so appending `?limit=1` to the URL returns just that version.

Three nested fields of the returned version answer the question. The values below come from the documented example response:

```json
{
  "components": [
    {"description": "description", "name": "review-pr", "type": "skill"}
  ],
  "content_scan": {
    "assessment": "warn",
    "reason": "credential_exposure",
    "status": "completed"
  },
  "created_by": {
    "email_address": "user@example.com",
    "type": "user_actor",
    "user_id": "user_01WxYzAbCdEfGhJkMnPqRsTu"
  }
}
```

Under `components`, the one entry has a `name` of "review-pr", a `description`, and a `type` of "skill". The `content_scan` object shows a `status` of "completed", an `assessment` of "warn" and the `reason` "credential_exposure". The creator appears in `created_by`, whose `type` is "user_actor" and which gives both a `user_id` and an `email_address`.